Bug reports, issue triage, migrations and dependency upgrades are well-defined work that keeps arriving, and the Claude Code team has a loop type for such streams. An event or a schedule starts the work without a person present in real time. Individual tasks finish on meeting their goals, but the routine continues until someone switches it off. The team controls usage by sending routines to smaller, faster models and reserving the most capable model for judgment calls. It names this a proactive loop.